**A directory change or variable persists, then disappears**

A command may find itself in the directory that an earlier command moved to, or see an environment variable set by another script in the thread. On another occasion that state may be gone, because a restart of the shell is possible at any moment. No call should depend on what an earlier one left behind. This describes the thread's shared `bash` shell in a cloud environment, with async tools in Claude Managed Agents (beta).